**I wrote a helper that creates a bare Claude Managed Agents session, then loops over its resources and calls `sessions.resources.add()` for each. Will memory stores go through that loop?**

They won't. `sessions.resources.add()` does not accept `memory_store`, and session creation is the only moment a memory store (a persistent collection of text files, in public beta) can be attached. Restructure the helper so the store entries are passed to `sessions.create` in `resources[]`, the array that also carries `file` and `github_repository` resources. In Python:

```python
session = client.beta.sessions.create(
    agent=agent.id,
    environment_id=environment.id,
    resources=[{"type": "memory_store", "memory_store_id": store.id}],
)
```

Because attaching is a session call, it uses the `managed-agents-2026-04-01` beta header.